A company selling an AI-first product has to use AI in its own work too, in etoro's view, and etoro applied that belief to how it looks and sounds. Compliance was built into production rather than left for a closing legal review. According to CEO Yoni Assia, AI replaced no one on the project and instead gave etoro's marketing team better tools. The work in question, done with Claude and Claude Design, was etoro's "Know better" rebrand.